A trailing `*` turns the `subject_prefix` of a Kubernetes federation rule into a prefix match in Claude API Workload Identity Federation (WIF). The value `system:serviceaccount:inference:*` therefore covers all service accounts in the `inference` namespace. Use it only if each of them should map to the same Anthropic service account. Otherwise keep the rule as specific as the workload allows, for example `system:serviceaccount:inference:inference-worker`.